**Apart from cases, compliance and blocklists, what other tools come with Didit for Claude? I'm mostly curious about alerts and audit logs.**

Both topics have tools in Didit's Claude marketplace listing. For alerts, the Didit MCP server offers `didit_alert_configure` and `didit_alert_list`, and the audit log tool is `didit_audit_log_list`. Branding has a pair of its own, `didit_branding_get` and `didit_branding_update`. The listing also names `didit_analytics` and `didit_context_get`. These tools belong to the server through which, according to the listing, Claude gets access to Didit's identity and fraud stack over natural language.